Three settlements, with GoodRx, BetterHelp and Premom, are cited as showing how broadly the FTC (Federal Trade Commission) has read a rule on health data. That rule is the Health Breach Notification Rule, and its current scope should be verified rather than assumed. The observation about the FTC's expansive reading and the advice to verify both come from the Privacy Currency Watch, current as of May 2026, in the privacy-legal plugin of Anthropic's claude-for-legal repository.